**Before and after: changed defaults in Claude Code 2.1.339**

Claude Code 2.1.339 (December 7, 2026) altered several behaviors that people meet without changing any setting. The table compares them.

| Situation | Earlier behavior | From 2.1.339 |
|---|---|---|
| Typing `/plugin install <name>@<marketplace>` | The details screen opened | The plugin installs at once, at user scope |
| A plugin is installed while a session is open | The session asked, or waited for `/reload-plugins` | The session loads it on its own |
| Resuming a Code Mode session where Code Mode is off | The resume was refused | The session usually moves to the ordinary tools for good |
| Claude's questions in the terminal | They had option previews and a "Chat about this" row | Both were removed |

Multiple-choice questions gained something in the same release. Typing on any option lets you answer in your own words, and Esc carries that text over to the prompt.

Two more defaults come with a setting. Remote Control began asking in the terminal before turning on by default, and an admin can still switch it on through `remoteControlAtStartup` in MDM or `managed-settings.json`. The reading of `disableRemoteControl` changed as well, so where Remote Control is now off, deleting `disableRemoteControl: true` from your settings files restores it.

In the VS Code extension, fresh installs began opening in the panel's new look. Anyone who prefers the earlier panel can turn off `claudeCode.newLook` in the settings.